**A ready-made request for tying out March headcount**

A newly hired budget analyst at a construction company is asked to explain why staffing numbers differ between HR, the plan, and accounting. He has the files in one folder but doesn't know how to phrase the request.

In Claude Cowork, with the folder `FY26-Close / Headcount / March` selected, he can paste this prompt:

```
Reconcile March headcount across the Workday roster, the FY26 plan, and payroll in the GL. Match by cost center and employee ID, list every difference (unplanned hires, budgeted heads still open, roster entries with no payroll, contractors miscoded as FTE), and write the reconciliation by cost center to the close folder.
```

GL is the general ledger and FTE is full-time equivalent. The prompt names the three data sets, says how they join, lists four kinds of difference, and states where the output goes.